Half the work is done for a crop-advisory texting service: its cloud identity provider is registered with the Anthropic organization, and a machine identity exists for the message writer. Nothing yet says which signed tokens are allowed to become that identity, or with what access.

The missing link in Workload Identity Federation is a federation rule (`fdrl_...`). It binds a federation issuer to a service account and amounts to the statement "when a JWT from issuer X has claims that look like Y, mint a token for service account Z with scope S."

In the Claude Console, the developer defines:

- **Match:** the conditions that the incoming JWT must satisfy.
- **Target:** the service account that a matched JWT maps to, here the message writer's.
- **Authorization:** the OAuth `scope` and the token lifetime (`token_lifetime_seconds`) that apply when the rule matches.